**Practice problems: pick the OAuth client and method for an MCP tunnel in Claude Enterprise**

Background: when an MCP server behind an MCP tunnel has an authorization server that Claude can't use through its published URLs, there are two methods. *Tunnel OAuth configuration* stores the URLs in a connector setting and leaves the metadata documents alone. *Split metadata* edits the documents to list one hostname for browsers and a tunnel hostname for Claude.

**Problem 1.** Another department owns the authorization server's metadata and won't change it. Which method fits?

*Answer.* Tunnel OAuth configuration, because you can't edit both documents. Its other triggers are internal clients that read either document to sign in, a preference against tunnel hostnames in them, and a server such as Keycloak that adds its own issuer to the redirect after sign-in.

**Problem 2.** That server supports neither dynamic client registration nor Client ID Metadata Documents, which Claude's OAuth client uses. What do you prepare?

*Answer.* Your own OAuth client. Register it with the authorization server, enter `https://claude.ai/api/mcp/auth_callback` as the callback URL, and record the client ID.

**Problem 3.** The Owner turns on **Tunnel OAuth configuration** and sees **Your own OAuth client** selected. Is that an error?

*Answer.* No, the form makes that selection when the setting is turned on. The setting is used with either your own client or dynamic client registration.

**Problem 4.** A manager asks which method spares connected members from reconnecting.

*Answer.* Neither guarantees it. Tunnel OAuth configuration needs a new connector, so members have to connect again. With split metadata they might need to, and the `issuer` changes for each application that validates it. Split metadata is also the choice only when none of the cases in Problem 1 applies.